Raw frames from a Zoom meeting reach a Windows app only after `IMeetingRecordingController::StartRawRecording()` is called. Receiving a given participant's video also takes a renderer made by `createRenderer()`, one per participant, bound to that person with `IZoomSDKRenderer::subscribe(userId)`; its quality is chosen with `IZoomSDKRenderer::setRawDataResolution()`. Each frame arrives in `IZoomSDKRendererDelegate::onRawDataFrameReceived(YUVRawDataI420*)`, and status changes arrive in `IZoomSDKRendererDelegate::onRawDataStatusChanged(RawDataStatus)`. The partner-built Zoom plugin's Meeting SDK (Windows) skill names these as the key APIs of the self-rendered approach in the Zoom Meeting SDK.